Three people share the repository for a community garden's workday scheduler, and each has a personal Claude API key. One of them wrote a helper that loads a key from a text file, and it breaks whenever a teammate stores the file somewhere else.

The Anthropic Python SDK makes the helper unnecessary. Calling `anthropic.Anthropic()` with no arguments creates a client that reads the API key from the `ANTHROPIC_API_KEY` environment variable. Each gardener sets that variable in their own environment, and the shared code stays identical:

```python
import anthropic

# Reads ANTHROPIC_API_KEY from the environment.
client = anthropic.Anthropic()
```

The `client` object is then what sends requests, such as `client.messages.create` with `model="claude-opus-5-6"`, `max_tokens=1024`, a `tools` array describing the scheduling function, and the volunteer's message. The variable name has to be exactly `ANTHROPIC_API_KEY`.